**Q: How do I turn thinking off on Claude Sonnet 5.6? My ticket tagger ran without it on Claude Sonnet 5.**

A: You can't, because thinking can't be disabled on Claude Sonnet 5.6. Whichever Sonnet or Haiku model you're leaving, move no-thinking code to adaptive thinking at `low` effort and raise its output limit. Effort is set in `output_config.effort`:

```json
{
  "model": "claude-sonnet-5-6",
  "output_config": {"effort": "low"}
}
```

That fragment shows only the model and effort fields of a Messages API request. Next, update your response code to handle thinking blocks. If your app shows users the thinking text, or the text that the model writes between tool calls, also set the thinking display.